**Citations in `/demand-draft`**

The `/demand-draft` skill in the litigation-legal plugin of Anthropic's claude-for-legal repository drafts demand letters but does not research citations. A `[CITE:___]` placeholder, which marks a spot where legal authority is needed, stays a placeholder. Authorities that the user provided in the demand intake are used in the letter. Where the user provided none, the blanks remain. The skill gives its reason in one sentence: "Inventing cites is malpractice exposure."